A chart that needs several colors can get them in three ways under the graphing skill of the claude-tag-data-viz plugin in anthropics/claude-tag-plugins. A list of colors is cycled until the requested count is reached, a single hex color becomes the starting point of a ramp, and supplying nothing cycles the default series. All three behaviors come from one function in the skill's chartkit helper module, where `n` is the number of colors and `base` selects the behavior:

```python
palette(n, base)
```